**Q: Three teams, three different Claude models in production. Can we all work from one to-do list for Claude Sonnet 5.6?**

Only partly. The Messages API migration checklist for Claude Sonnet 5.6 has a core of shared steps, and the rest depends on the model each team is leaving. Seven starting models are covered: Claude Sonnet 5.5, Claude Sonnet 5, Claude Sonnet 4.6, Claude Sonnet 4.5, Claude Sonnet 4, Claude Haiku 5.5, and Claude Haiku 4.5. A team on Claude Sonnet 5.5 has the fewest steps, and the others have more, so give each team the list for its own model. All seven lists close with the same step: test in a development environment before you switch production traffic.